**Datadog connector: required for postmortems in Cowork?**

No, it's optional. When you draft an incident postmortem in Claude Cowork, the Datadog connector has one role: it attaches the error-rate and latency graphs for the impact window. The timeline evidence comes from the other two connectors, with Slack supplying the timestamps, decisions, and status updates from the incident channel, and PagerDuty supplying the alert timeline, who was paged, and the acknowledged and resolved times.

Graph screenshots can also go into the working folder that you point Claude at, next to your postmortem template and log exports. A file such as `error-rate-graph.png` fits there.